When the Claude Managed Agents server examines a tool call, finds it safe and executes it, the event records both the outcome and the policy behind it. The outcome is the top-level `evaluated_permission: "allow"`. The policy and the server's verdict are in `evaluation`, which names `auto`:

```json
{"type": "auto", "evaluated_permission": {"type": "allow"}}
```

This form carries no `reason_code`, which accompanies `ask` and `deny` determinations. A custom tool's call is handed to your client marked `allow` for you to execute.